Installing from a local plugin marketplace takes two commands inside `claude-code/mods`, once the anthropics/claude-code-playground repository has been cloned:

```bash
claude plugin marketplace add ./
claude plugin install replay-theater@claude-code-playground-mods --scope user
```

Someone who wants only a single-session trial runs `claude --plugin-dir ./replay-theater` from that folder instead, and `claude plugin validate ./replay-theater` checks the plugin beforehand. All of these commands target Replay Theater, the Claude Code mod that steps through Claude's file edits one diff at a time.